**Why custom tools need a permission check in your code**

Claude Managed Agents (beta, header `managed-agents-2026-04-01`) uses permission policies to control which tool calls can run. For a custom tool, meaning a tool that you define and your own application executes, enforcement depends on your code. The platform evaluates each call and records the outcome, but your application is the one that runs the tool, so it has to read that outcome first.

The outcome is carried in a field on each call named `evaluated_permission`. The Java and PHP SDKs spell it `evaluatedPermission`, and the C# and Go SDKs spell it `EvaluatedPermission`. It holds one of three values, and each value calls for a different action.

With `allow`, the call is cleared. Your application runs the tool and sends the result to the session.

With `ask`, a decision is pending. Your application approves or denies the call by sending a `user.tool_confirmation` event, and it executes the tool only in the case where it approved. The confirmation comes before execution, never after.

With `deny`, your application leaves the call alone. The agent receives a tool result that says the call was denied. A denial made by the server under the `auto` policy can't be overridden by your client: sending a `user.tool_confirmation` for a call whose outcome isn't `ask` gets a 400 error.

An application that ignores the field can run calls that were denied, or calls still waiting for approval. For that reason, put this check in place before you add a `permission_policy` to any custom tool definition.